**`Nothing was sent. Turn off Remote Control to use fixes.` in Claude Code**

Seeing `/usage` close with `Nothing was sent. Turn off Remote Control to use fixes.` means Remote Control connected after you opened the screen and before you pressed `f`. A missing `f` hint in the footer can have the same cause, because no hint appears while Remote Control is connected. The remedy has three steps: disconnect Remote Control, reopen `/usage` from the Claude Code prompt, then press `f` once more. The feature being blocked is the fix shortcut (v2.1.305 or later), which acts on usage recommendations.